**Why an automatic controller bump deserves a pause**

The dependency bot at a software agency has proposed a newer version of a cluster component, and Hannah, the on-call engineer, usually approves such updates in a batch. This one is the Agent Sandbox controller, which manages the pods of the agency's self-hosted Claude Managed Agents sandboxes.

She should check compatibility first. The Helm chart `cma-sandboxes` works with upstream controller release v1.0.1, and with the Agent Sandbox add-on of GKE 1.35, 1.36 and 1.37.

The update also carries more weight than a routine bump. The controller creates every sandbox pod in the cluster, in every namespace, so a new controller version should be treated as a change to the sandbox boundary. Hannah takes it out of the batch and schedules a review of its permissions and release notes, followed by a trial on a cluster that serves no sessions.